**`claude_user_role_updated`**

`claude_user_role_updated` is an activity type returned by the Compliance API endpoint `GET /v1/compliance/activities`. Its scope is wider than its name suggests. It records a change to a user's role within the organization, and it also records the user being added to the organization or removed from it. A record of this type can therefore reflect a membership change rather than a move from one role to another.